**Finding out who left**

Cancellations at an online tutoring service rose after spring, and Mei, who heads customer success, wants to study the departures, group customers for comparison, and look at free users alongside paying ones. She scans the tool list of the ChartMogul plugin in the Claude marketplace to see whether those subjects appear.

They do. For churn, the loss of customers, the plugin has `churn_summary` and `churned_subscribers`. For cohorts, groups of customers analyzed together, it has `cohorts` and `cohorts_summary`. Two further tools concern the subscriber base: `customer_count` and `free_and_paid_subscriber_movements`. Mei also sees a pair of reference tools, `cfl_reference` and `cfl_reference_for_plan_filters`. ChartMogul's description names uncovering churn drivers as one use of its MCP server, which matches the question she started with.